CLAUDE.md files, nested CLAUDE.md files in subdirectories, and the rule files in `.claude/rules/` all supply instructions to Claude Code, and they need to agree with each other. If two instructions contradict, Claude may pick one arbitrarily. Review all three places periodically and remove anything outdated or conflicting, so that no pair of instructions leaves the choice to chance.